A museum's gallery guide on Claude Fable 5.2 must do three things mid-visit: tell Claude a wing has closed, offer a ticket-upgrade tool, and later withdraw it. The developer wants to know which of these requires opting into a beta on the Claude API.

All three go out as appended `role: "system"` messages. That leaves everything already sent untouched, so preserved thinking (the check that ties each `thinking` block to the unchanged conversation before it) still passes.

The plain notice needs no beta on Claude Fable 5.2:

```json
{"role": "system", "content": "The east wing is now closed."}
```

Offering the tool uses a `tool_addition` block, and withdrawing it uses a `tool_removal` block. Both blocks come under a single beta, `mid-conversation-tool-changes-2026-07-01`. The other beta case is `clear_at`, which makes a system message apply to one turn and uses `mid-conversation-system-clear-at-2026-08-21`.